**Can accounting treat this as a quote?**

The bookkeeper at a small tour-guide audio company asks the developer to attach "the Anthropic price chart" to a purchase request, as proof of what Claude will cost. The chart, from Anthropic's cost-and-intelligence guide, carries the label "notional USD".

That label marks a calculation. Anthropic took the token counts of each request in the benchmark run and priced them at the guide's stated rates, which unless noted are the list prices in effect when the benchmark ran. No invoice produced those amounts.

The chart works for comparing configurations on the benchmark shown, and the developer should describe it that way: computed from token counts, not billed. For the purchase request, apply the same method to the audio company's own workload by counting the tokens its requests use and multiplying by the rates for the chosen Claude model.